**Q: I configured the Claude Office add-in for our cloud a while back. When I update the claude-for-msft-365-install plugin, I have to go through the whole setup wizard again, don't I?**

No. Updating the plugin takes one command and a restart. Pull the latest version with:

```bash
claude plugin update claude-for-msft-365-install@claude-for-financial-services
```

Then restart the session, which is what applies the update. The setup wizard, `/claude-for-msft-365-install:setup`, needs to be re-run only if you want to regenerate the add-in's manifest with new options. If you have no new options to put in the manifest, the update command and the session restart are the complete procedure, and the wizard can be left alone.